**Valid replay test: two preconditions**

A replay test resends captured Claude API conversations to see whether their `thinking` blocks pass the preserved-thinking check for unchanged history. It is valid under two conditions. The capture comes from the HTTP layer, because one rebuilt from ORM or domain objects hides the re-serialization that the check catches. And the replay uses a key from the organization that produced the capture, because another organization's capture still gets its blocks dropped, without diagnosis, which teaches nothing about the harness.